**Token usage of a programmatic tool calling response**

Programmatic tool calling (PTC) is a Claude API feature in which Claude writes code that calls tools from the code execution environment instead of going back through the model for every invocation. The example run in the Claude Cookbook's Python PTC tutorial (November 24, 2025, model `claude-sonnet-4-6`) recorded token usage for each response. The response whose only content was eight `get_expenses` calls made by the running code reported 0 input tokens, 0 output tokens and 0 total tokens. The response before it, in which Claude wrote the code, had reported 4,134 input and 539 output tokens.